**Can I name my storage bucket `acme.claude.retention`?**

*We use dots in our naming convention, and I'd like to keep it for the Enterprise Frontier Safeguards bucket.*

Dots aren't allowed. When you register an Amazon S3 bucket as External Storage for customer-owned storage (Enterprise Frontier Safeguards is in beta), the `bucket_name` in `provider_config` may contain only lowercase letters, digits and hyphens. It has to be 3 to 63 characters long, begin and end with a letter or digit, and be globally unique. A name like `acme-claude-retention` fits the format. One more condition applies if the setup file from the Claude Console will create the bucket: choose a name that doesn't belong to a bucket you already own.